**`tool_definition` wrapping an `mcp_toolset` (beta)**

`tool_definition` is the `tool` type that carries a definition by value inside a `tool_addition` block. When that definition is an `mcp_toolset`, the block makes an MCP connector server's tools available from that point in a Claude Messages API conversation, and `tools` needs no edit. The toolset object matches the one accepted in `tools`, so `default_config` and `configs` are allowed. This beta requires `inline-tools-2026-09-15` plus one `mcp-client` header, with the server listed in `mcp_servers`.

```json
{
  "role": "system",
  "content": [
    {
      "type": "tool_addition",
      "tool": {
        "type": "tool_definition",
        "definition": { "type": "mcp_toolset", "mcp_server_name": "calendar" }
      }
    }
  ]
}
```